The pact-implementor and pact-maintainer agents are both part of the Swagger Contract Testing plugin in the Claude marketplace. The pact-implementor agent builds a new Pact client library from scratch in any language and is meant for languages that do not yet have a Pact implementation. The pact-maintainer agent handles Pact ecosystem maintenance, which includes auditing the health of a PactFlow workspace, fixing failing verifications, cleaning up stale branches or old versions, and updating consumer tests.